The BusyCal plugin for Claude creates calendar items with four tools. Events are made with `create_event` and tasks with `create_task`. The other two are `create_natural_language_item` and `duplicate_item`, whose names refer to items in general and not to events or tasks specifically. The plugin is listed in the Claude marketplace, and the items it creates are created through BusyCal on the user's Mac.